The customer-inquiry-intake skill, part of the Claude for Manufacturing plugin, extracts information from incoming requests for quotation (RFQs). Its reference file, arrival-formats.md, states the reason it exists: RFQs have no standard format when they reach a plant. The same file characterizes the extraction as "mechanical, high-volume work" and says that it is currently done by the most expensive person in the department.